Pressing Delete or Backspace, or cutting, after arrowing down to a row can remove a different layer than the one you meant. Those keys follow the canvas selection, not the row you have reached. The safe order is to press Return on the row, which makes that layer the canvas selection, and then delete or cut. This known limitation concerns the list of layers in the properties panel of Claude Design, a panel opened with Cmd+\ (Ctrl+\ on Windows).